Hoping to stop Claude Code sessions from using Artifacts, IT manager Olu blocks `*.frame.claudeusercontent.com` at the company's self-hosted Agent Proxy. Sessions still have the Artifact tool afterward.

Blocking that host, the Artifact host, affects network requests to it. The tool itself stays on. Turning it off takes an environment variable, set on the runner:

```
CLAUDE_CODE_DISABLE_ARTIFACT=1
```

The variable belongs in the runner's environment, so adding it to the Agent Proxy's unit or pod spec is the wrong place. Olu may still keep the host block, through a blocked domain in a Claude Tag bundle or a request hook, because the Artifact host is reachable by default and also serves pages that people outside his organization publish.